Provenance, the condition on which `add_to_cart` is gated in the `anthropics/commerce-agents` shopping tools, comes from three read operations. Searching for products records it, and so does fetching a product's details. Items that appear in the customer's orders also count. In storefront-mcp-server, the repository's MCP server for an agent hosted on Managed Agents, those three reads are the tools `search_products`, `get_product_details` and `get_orders`.